Bucket CORS for Claude Office add-in skills is set once and allows GET from `https://pivot.claude.ai`. The claude-for-msft-365-install bootstrap guide gives a form for each cloud. S3 and GCS each take a `cors.json` file applied by the command in the comment, and Azure takes a single command.

```json
// S3 — aws s3api put-bucket-cors --bucket <name> --cors-configuration file://cors.json
{ "CORSRules": [{ "AllowedOrigins": ["https://pivot.claude.ai"], "AllowedMethods": ["GET"], "AllowedHeaders": ["*"] }] }
```

```bash
# GCS — gsutil cors set cors.json gs://<bucket>
[{"origin": ["https://pivot.claude.ai"], "method": ["GET"], "responseHeader": ["*"]}]
```

```bash
# Azure — az storage cors add --services b --methods GET --origins https://pivot.claude.ai --allowed-headers '*' --account-name <name>
```